**`always_ask` on MCP tools that write**

`always_ask` is the Claude Managed Agents (beta) permission policy that holds a tool call for approval. For an agent that reads MCP results or repository files and also holds MCP tools that write, use it on a writing tool in two cases: when you cannot undo the tool's changes, and when text in a tool result should not be enough to make the tool run. Alongside the policy, enable only the tools the agent needs.